The quick probes in the Zoom plugin's REST API runbook, from Anthropic's knowledge-work-plugins repository, are two GET requests sent with a bearer token. The first validates that the token can access account context; the second lists the current user's meetings as a quick schema check.

```bash
curl -X GET "https://api.zoom.us/v2/users/me" \
  -H "Authorization: Bearer $ZOOM_ACCESS_TOKEN"

curl -X GET "https://api.zoom.us/v2/users/me/meetings?page_size=30" \
  -H "Authorization: Bearer $ZOOM_ACCESS_TOKEN"
```

The runbook expects JSON responses with HTTP 200, or clear JSON error codes, and not HTML error pages.